**Does a third party learn your egress IP address?**

With an MCP tunnel on Claude Platform (research preview), one does. The transport provider gets the egress IP of the machine running the cloudflared connector, a fingerprint of that host, the `*.tunnel.anthropic.com` subdomain assigned to you, and the timing and byte-volume of connections. It can't read what your Model Context Protocol (MCP) requests and responses contain. That provider is Cloudflare, a subprocessor for the preview, and its agreement with Anthropic limits its use of the telemetry.